Asking "what happened overnight", or requesting "morning call prep" or a "daily note", matches the wording that one skill in the earnings-reviewer agent plugin lists as its triggers. The phrases "morning note", "morning meeting" and "trade idea" are on the same list. The skill these six phrases call up is morning-note, which Anthropic publishes in the anthropics/financial-services GitHub repository for drafting analysts' morning meeting notes.